**Using Entra ID app roles in place of groups**

App roles assigned to people in Microsoft Entra ID can drive role mapping on a self-hosted Claude Managed Agents server. They solve a specific problem: Entra ID omits the `groups` claim for anyone who belongs to many groups, leaving that person without a match among the `roles` entries. The other remedy is to have Entra ID emit only the groups assigned to the application. If you choose app roles, the server reads them once the `auth.issuers` entry has `groups_claim: roles`.